**Q: Which classes am I actually going to be working with in the Zoom Probe SDK?**

There are two core classes: `Prober` and `Reporter`. That list comes from the Probe SDK reference map in the probe-sdk skill of the partner-built Zoom plugin for Claude, which lives in the GitHub repository anthropics/knowledge-work-plugins. The plugin helps with planning, building and debugging Zoom integrations, and its reference map is a short index of names and links for the SDK. It names `Prober` and `Reporter` as the core classes but does not describe their constructors or say which method belongs to which class. For that level of detail, the map points to Zoom's API reference at https://marketplacefront.zoom.us/sdk/probe/index.html.